A warehouse operations engineer named Tomasz has two chores for the afternoon. He needs to add a new note about dock schedules to the place where his agent's notes are kept, and then check what else that place already holds.

Both chores use one URL in the beta Memories API for Claude Managed Agents, where a memory store holds entries called memories. The HTTP method decides which job is done:

```
POST /v1/memory_stores/{memory_store_id}/memories
GET  /v1/memory_stores/{memory_store_id}/memories
```

The `POST` request is the Create a Memory operation, and the `GET` request is List Memories. Neither path includes a memory ID, only the ID of the store. Tomasz fills in `{memory_store_id}`, sends `POST` to add the dock-schedule note, and then sends `GET` to the same address to see the memories in that store.